At most four properties go into the `tools` entry that lets Claude wait for an async result on the Claude Messages API. Two are optional: a limit on one wait, in seconds, and the cache setting that any tool can have, written `max_wait_seconds` and `cache_control`. The other two never vary, and they identify the entry as the wait tool of async tools:

```json
{ "type": "wait_20261101", "name": "wait", "max_wait_seconds": 600 }
```

Here `wait_20261101` and `wait` are the fixed values. The model has to be Claude Opus 4.8 or newer, such as `claude-sonnet-5-6`.